**`Couldn't send feedback` on Claude Code versions before v2.1.281**

Before v2.1.281, Claude Code failed every send with `Couldn't send feedback` once a Remote Control **Stop** or an urgent cross-session message had arrived while the `/feedback`, `/bug`, or `/share` dialog was open. Sending again from that same dialog kept failing. On those versions, the workaround is to close the dialog, open it again, and then submit the report.